# Briefing: the market overview step of the sector-overview skill

Step 2 of the `sector-overview` skill in Anthropic's anthropics/financial-services repository (market-researcher agent plugin) describes the market in three parts before individual companies are profiled.

**Market size and growth.** The skill asks for the total addressable market (TAM), accompanied by its source. Historical growth is stated as a 5-year CAGR, or compound annual growth rate. A forecast growth rate follows, together with the key assumptions behind it. The market is then segmented by product, geography, end market and customer type.

**Industry structure.** Whether the sector is fragmented or consolidated is judged by the market share of the top 5. A value chain map answers the question of where value accrues. Business models are classed as subscription, transaction, licensing or services, and barriers to entry as capital, regulatory, technical or network effects.

**Key trends and drivers.** This part lists secular tailwinds, meaning long-running favorable forces, as 3-5 major trends. It also covers headwinds and risks, technology disruption vectors, regulatory developments, and M&A activity and consolidation trends.

**Cautions that bear on these numbers.** Three of the skill's notes concern data quality. All market size data must be sourced, with the research firm or methodology cited. Claude is told to "Distinguish between TAM hype and realistic addressable market". And since sector overviews age fast, the report should note the date and flag any data that may be stale.